**Q: So CodeRabbit only uses Claude to spot bugs, correct?**

Bug detection is one of five uses. Anthropic's case study on CodeRabbit, an AI code review platform, lists what the company delivers with Claude:

- Real-time code reviews that give contextual feedback during development.
- Clear summaries that make complex code changes quick to understand.
- Impact assessments that help teams grasp the architectural implications of a change.
- Early detection of errors and bugs, along with improvement suggestions.
- Unified quality assurance that combines security tools with linting, the automated checking of programming style and errors.

Catching bugs therefore sits alongside explanation, architectural assessment and the consolidation of quality tools.